Comments like `# ours, not the client's` are scattered through the Python code of a board-game rulebook editor. They mark the Claude calls that the company covers for publishers. The maintainer would rather have the request itself name the payer.

Linked billing, in beta as part of Claude Platform OAuth, has a field for it. Setting `bill_to` to `"self"` inside `billing_policy` says that the operator, the company running the app, pays. The request needs the beta header, so this call uses `client.beta.messages.create`:

```python
client = anthropic.Anthropic()

message = client.beta.messages.create(
    model="claude-opus-5-6",
    max_tokens=1024,
    messages=[{"role": "user", "content": "Hello, Claude"}],
    betas=["user-profiles-billing-2026-10-01"],
    user_profile_id="uprof_01HV9Z",
    billing_policy={"type": "billing_policy", "bill_to": "self"},
)
```

The publisher's profile ID still goes in `user_profile_id`. If Anthropic has limited the operator's organization to billing customers, the Claude API refuses this request with `linked_billing_required`.